Site reliability engineer Noor is watching a log-analysis job in Claude Code and sees wording about errors each time she opens `/tasks`. She can't tell whether to sit tight or dig into the server. The job is an MCP task, a long Model Context Protocol tool call running on the MCP server, and the exact message decides it.

If the entry reads `status requests come back with errors; retrying…` or `the server rejected this task's id; asking again…`, the right move is to wait, because Claude Code is retrying on its own. If it reads `status requests to server '<name>' came back with errors, and none succeeded in 300s`, she checks the MCP server's health or its logs. The job may still be running in either case, and the `300s` message stays on the entry even after contact returns.